# Design note: enabling PR Steward for dependency bots

**Goal.** Let PR Steward, the Claude Code feature that pushes fixes to pull requests, work on a dependency bot's pull requests in our github.com repository. Branch rules are in place, PR Steward is on, and the repository has been added.

**Work and ownership.** There are four steps: list the bot in `.claude/skills/steward/SKILL.md` on the default branch, set the repository's **Steward** option, check the **Runs for** setting that controls which authors PR Steward works for, and test on one of the bot's pull requests. The two middle steps must go to someone with the Owner role or the Claude Ship Admin permission.

**Choosing the Steward option.** It's found at **Organization settings > Claude Ship**, by clicking **Edit** beside the repository. PR Steward starts on the bot's pull requests, whether by itself or on request, only under **On** or **On (including drafts)**. Both have a side effect to announce to the team: PR Steward will also start by itself on people's eligible pull requests.

The two options differ on drafts. Under **On**, PR Steward doesn't start by itself on a bot's draft. Someone has to mark it ready for review and, if its checks have already failed, also comment `@claude steward`. **On (including drafts)** removes that restriction. We propose **On**.

**Risk: unread merges.** A PR Steward fix can merge before any person reads it. Examples include setting `allow_auto_merge: true` under `steward:`, starting PR Steward by hand on a pull request with GitHub's auto-merge on, turning on auto-merge after PR Steward starts, and using a bot that merges its own pull requests. Branch rules decide whether a review comes first, so we'll recheck them before rollout.